# Acceptance tests for OpenTelemetry tracing in an Anthropic Go SDK service

This test plan verifies a Go service that streams Claude responses and runs tools with the Anthropic SDK's tool runner. A span is one timed operation in a trace.

**Test 1: SDK spans sit inside the service's trace.** Call the SDK from inside one of the service's own spans. The SDK span should appear beneath it. On failure, confirm that the call really runs inside that span and that the tracer provider, the object that creates spans, is registered correctly.

**Test 2: tool spans have the right children.** Have a tool start a span of its own. That span should nest under the SDK's tool span. In Go this works when the tool starts the span from the `ctx` that the tool runner passes to it.

**Test 3: outgoing headers match the intent.** Inspect a request to the Claude API. The SDK writes tracing headers with the application's propagator, so a missing `traceparent` means that the W3C trace context propagator isn't registered. A `baggage` header, which carries key-value pairs, is sent with each request when the propagator writes baggage too. If the service should send trace context only, register the W3C trace context propagator by itself.

**Test 4: abandoned streams finish their span.** Stop reading a stream halfway. Its `anthropic.messages.create` span ends only after the code has read the whole stream or closed it, so an open span shows that the early exit path lacks a close.

**Test 5: streamed responses are recorded.** Turn on content mode, which puts prompts and responses in spans, and read a stream. The span contains the model response only when the stream is read with `Messages.NewStreaming()`, Go's equivalent of `messages.stream()`.